**Q: Claude Code says it ran out of stack linking a file in my mod, but that file is tiny and barely nested. What else could it be?**

Look at what the file imports. The reason `the engine ran out of stack linking the file and its imports` has two possible causes: code in the hooks module is nested too deeply, or its chain of imports is too long for Claude Code to load. The line starts with the mod's name and `hooks module did not load:`, then gives a file's name and this reason.

Search the named file and also the files its imports reach. Find the most deeply nested code among them and rewrite it to nest less, or shorten the chain of imports. If you didn't write the mod, ask its author to fix it.